**A teammate's Rust program prints Claude's reply with one `println!` and no loop. My Java version has a `for`. Did she skip a step?**

She didn't. The response type in the Anthropic Rust SDK has a `text()` method, so the Rust quickstart for the Claude API outputs the answer like this:

```rust
let message = client.messages().create(params).await?;
println!("{}", message.text());
```

Your Java loop is also the expected pattern. A response carries its content as blocks, and the Java, PHP and Ruby quickstarts each step through those blocks and print only the ones that hold text. In Java that reads:

```java
for (var block : message.content()) {
    block.text().ifPresent(textBlock -> IO.println(textBlock.text()));
}
```

The two programs do the same job and put Claude's written answer on standard output.